For a Claude-generated app to work end to end on day one is the goal that the Claude Marketplace listing attaches to Netlify Enterprise's built-in backend features. Data storage, identity and forms come with the platform, as do edge functions and serverless functions. The listing's claim is that a team gains these backend capabilities without infrastructure when it uses Netlify Enterprise.